A Claude Enterprise organization whose Claude Tag sessions use a self-hosted runner pool can still retrieve transcripts of the sessions that began in Slack. Anthropic's announcement of November 3, 2026, lists self-hosted runner pool sessions among those covered by this beta. The place to request these transcripts, along with those of other Claude Tag sessions started in Slack, is the set of remote session endpoints in the Compliance API.